**Contradiction and litigation-sensitivity criteria (claude-for-legal)**

The internal-investigation skill in Anthropic's claude-for-legal employment-legal plugin devotes two of its document pull criteria to what a document's language reveals. Criterion 5 surfaces a document whose language contradicts any account already in the investigation log, and it requires flagging the specific contradiction along with the log entry it conflicts with. Criterion 6 surfaces language that would be sensitive in litigation. The skill lists discriminatory terms, threats, discussions of protected characteristics or activities, and financial irregularities matching the allegation pattern.